Snow-plow routes for a small city are drafted by an agent on Claude Haiku 4.5. The developer gave it access to a stronger model for planning help, but the first turn usually passes without a request for it.

This setup is the advisor tool (beta, Messages API, header `advisor-tool-2026-03-01`), in which a fast executor model consults a more capable advisor model mid-generation. The remedy for under-calling is a mid-conversation nudge: if a Haiku executor has not called the advisor in its first assistant turn, send a short reminder as another user message before the second.

The executor's family decides whether this is worthwhile. Anthropic's testing found that Claude Haiku 4.5 task pass rates rose by roughly 7 percentage points with the nudge. Sonnet rates showed no measurable change and Opus rates fell slightly. Because early nudges can trigger premature calls, measure when the first call normally comes before adding one.